Hooks are a Claude Code feature that runs commands you specify at particular points in Claude Code's lifecycle, such as before a tool call, after a tool call completes, or when Claude finishes responding. Their defining property is that they are deterministic: a configured hook always runs when its lifecycle point arrives. Each hook is tied to an event, which is the named moment that triggers it, and carries the command to execute at that moment.